Sam built a language-practice chat app that has no tools at all: learners type, and Claude replies. A teammate shrank an agent's long history with one parameter, and Sam hopes to copy that line into his chat loop.

The line will not carry over. His teammate used `compaction_control` in the Anthropic Python SDK (0.74.1 or later), which automatically replaces the conversation history with a summary past a token threshold. Per the Claude Cookbook of November 24, 2025, that parameter works with `tool_runner`, for agentic workflows with tools. Simple chat applications without tools implement compaction manually, using the same principles.

For Sam, that means tracking token usage after each turn, requesting a summary once his threshold is exceeded, replacing the history with that summary and continuing. If his app runs on Opus 4.6, the recommended option is server-side compaction, which needs no SDK-level configuration.